The validate-data skill in Anthropic's Data Analyst plugin formats its output as a "Validation Report." Issues carry a severity, and each spot-checked metric is marked verified or discrepancy found:

```
## Validation Report

### Overall Assessment: [Ready to share | Share with caveats | Needs revision]

### Methodology Review
[Findings about approach, data selection, definitions]

### Issues Found
1. [Severity: High/Medium/Low] [Issue description and impact]
2. ...

### Calculation Spot-Checks
- [Metric]: [Verified / Discrepancy found]
- ...

### Visualization Review
[Any issues with charts or visual presentation]

### Suggested Improvements
1. [Improvement and why it matters]
2. ...

### Required Caveats for Stakeholders
- [Caveat that must be communicated]
- ...
```

The template thus has seven headed parts, beginning with the overall assessment.